**Worked example: a claude.ai user opens the Claude Console**

Priya already uses Claude at claude.ai with a Claude account, and she also has a Console account for reaching the Workbench and the Claude API. One person can hold both. They are separate accounts, although the same email address may be used for each, and Priya uses one address for the two.

On her laptop's web browser, she goes to the Claude Console, types her address into the email field, and clicks "Continue with email." That sends a message with a login link under the subject line "Secure link to log in to Claude Console."

She happens to read the message on her phone. It contains a "Sign in to Claude Console" button, and she taps it. Because the phone is not the device that asked for the email, the button generates a verification code. Priya returns to the laptop, where the request began, and enters the code there to authenticate.

Her email address is tied to two Console organizations, and she wants the one that isn't currently active. She clicks her initials in the bottom left corner, which opens a menu of every account tied to the email address she logged in with. She selects the organization she wants and then looks for the check mark, which indicates the active account, to confirm the switch.